The owner of a small bakery drafted a new menu page in Claude and wants her business partner and her brother to look it over. Neither of them will bother creating an account for a quick review, and she has no wish to publish an unfinished page first. The listing for dot., a feedback plugin in the Claude marketplace, addresses these obstacles in one line: "No deploy, no signup for reviewers, no switching tabs." By the listing's account, she does not have to deploy the page to collect comments, the two reviewers do not have to register, and she does not have to move between tabs. She asks Claude for a dot. review link and sends it to them, and they leave pinned comments by clicking on the page.